**Worked example: several days in one repository with Cognee Memory**

Suppose a developer has added the Cognee Memory plugin to Claude Code and starts work on an unfamiliar repository. Four of the plugin's components match four requests along the way.

**Indexing.** The developer begins with "index this repo". That request fits cognee-code, which loads the repository into Cognee's code graph. Structural questions can then be put to the graph, such as which callers a function has. The component answers deterministically, and besides callers it covers impact analysis, paths and endpoints.

**Retrieving context.** Later the developer needs background on the project. The cognee-recall component retrieves relevant context by searching Cognee memory, meaning the permanent knowledge graph together with the code graph of the repository that was indexed. It can filter by data category. Of the three categories, which are user, project and agent, the developer picks project.

**Removing something.** One stored note has gone out of date, and the developer says "delete that from memory". This is the case for cognee-forget, which removes data stored in Cognee memory when the user asks to forget, delete or remove it.

**Looking back.** After several days the developer asks for a review of the period. The cognee-digest component produces a multi-day digest of the developer's own coding-agent sessions. It reports sessions per day and per project, lists the most-edited files, and includes every lesson Cognee distilled into the knowledge graph within that window.